**Q: A teammate told me to use `--rewind-files`, but I searched the whole `claude --help` output and it isn't there. Did they make it up?**

They didn't. The Claude Code CLI accepts `--rewind-files` even though `claude --help` omits it, so its absence from the help text is expected. The flag restores files tracked by file checkpointing to a checkpoint, which is identified by the UUID of the user message for a prompt that started a turn. Pair it with `-p` and `--resume`, and set the environment variable that direct `claude -p` runs require:

```bash
CLAUDE_CODE_ENABLE_SDK_FILE_CHECKPOINTING=true claude -p --resume <session-id> --rewind-files <checkpoint-uuid>
```

You need both the session ID and the checkpoint UUID from the earlier session.